# Troubleshooting errors from the Claude Academy enrollments endpoint

This entry covers failures of the Admin API request `GET /v1/organizations/academy/enrollments`, which lists members' course enrollments in Claude Academy. Error bodies use the usual Claude API error format. Start from the status code.

**400 `this endpoint is not supported for this organization type`**

The key belongs to an organization that isn't a Claude Enterprise organization. Switch to a key from one that is.

**401**

Three problems produce this code: the key is the wrong kind, it has been disabled or deleted, or only part of it reached the server. Confirm that you are sending an active Enterprise Admin API key in full. Neither a Console Admin API key nor a Developer API key is accepted here.

**403 `Missing required scopes. Got: {scopes} Needed: {scopes}`**

A scope is a permission carried by the key, and this endpoint needs `read:academy`. Create a key that has that scope and use it instead.

**404**

Two different situations return the same 404, so the response won't tell you which one applies. Check both:

1. The key is for a parent organization. Replace it with a key created in claude.ai inside the organization whose enrollments you want to read.
2. Your organization has HIPAA readiness enabled. The endpoint isn't available to such an organization, and there is no solution.

**429**

Your organization has sent too many requests. The enrollments endpoint has a limit of its own in addition to the Admin API's rate limit. Read the `retry-after` response header, wait that many seconds, and then repeat the request. If your script fetches in parallel, change it to send one request at a time.